**How to print your organization's Claude API rate limits in Python**

This procedure uses the Rate Limits API, a part of the Claude Admin API, through the Anthropic Python SDK.

1. Put an Admin API key in the `ANTHROPIC_API_KEY` environment variable. The SDK's default client takes the key from there, and so does the CLI.
2. Create the client with no arguments and call the organization-level list method.
3. Loop over the result.

```python
client = anthropic.Anthropic()

rate_limits = client.organization.rate_limits.list()

# Automatically fetches more pages as needed.
for entry in rate_limits:
    models = f" ({', '.join(entry.models)})" if entry.models else ""
    print(f"{entry.group.type}{models}")
    for limit in entry.limits:
        print(f"  {limit.type}: {limit.value}")
```

No paging code is needed, because iterating this result requests further pages on its own.

Every `entry` is one rate limit group, meaning a set of limits together with whatever counts against them. The test `if entry.models` matters: `models` holds model IDs and aliases only on entries whose group type is `model_group`, and it is `null` on the other group types, so joining it unchecked would fail.

The inner loop walks the `limits` list, made of `{type, value}` pairs. In each pair, `type` identifies the limiter, for example `requests_per_minute`, `input_tokens_per_minute` or `output_tokens_per_minute`, and `value` is the number configured for it. A message batch group prints a line such as `enqueued_batch_requests: 500000` beneath the heading `batch`.

Workspace limits have a separate Python accessor, `client.organization.workspaces.rate_limits`, alongside the `client.organization.rate_limits` accessor used above.